A command that runs for 2–3 minutes in the foreground of Claude Code's Bash tool returns nothing until it exits. For M5Stack provisioning, that silence resembles a hang and keeps the button-press prompt from the user. Redirecting with `2>&1` does not solve it, since streaming is what is missing. The remedy is a launch with `run_in_background: true` that writes a log:

```
python3 scripts/onboard.py --apps buddy 2>&1 | tee /tmp/m5-onboard.log
```

Claude then follows the log through the Monitor tool or by periodic `tail` via Read. This is how the m5-onboard skill in the cwc-makers plugin instructs Claude to invoke `onboard.py`.